A cryptographer about to start a many-hour proof attempt wants long answers allowed and slow helpers left alone, without changing how her other projects behave. Anthropic's math-proof plugin for Claude Code asks for this `"env"` block to be added once:

```json
{
  "env": {
    "CLAUDE_CODE_MAX_OUTPUT_TOKENS": "128000",
    "CLAUDE_CODE_DISABLE_BACKGROUND_TASKS": "1",
    "CLAUDE_ASYNC_AGENT_STALL_TIMEOUT_MS": "14400000"
  }
}
```

The first line allows long responses. The second keeps sub-agents in the foreground by turning background tasks off. The third gives a silent worker sub-agent four hours before it is cut off. The block can go in `~/.claude/settings.json`, but since she wants it limited to one directory, she puts it in `.claude/settings.json` in the directory she runs from. The settings affect every session that reads the file, so she should remove them when she stops using the plugin.